Four researchers report to Ingrid, and their findings docs look as if they came from four companies. One groups by feature and another by emotion, and each formats quotes differently. Product managers complain that they have to relearn the layout with every study. A style guide on the team wiki hasn't helped.

Sharing a custom skill from Claude Cowork fits here. Ingrid tells Claude her rules during a synthesis task, including her taxonomy (the categories used to cluster observations) and her quote format. She then asks Claude to make the task into a skill called `/interview-findings`, reviews it and saves it if Claude hasn't already.

That skill now carries the taxonomy and the quote format. When she shares it with her teammates, every researcher clusters the same way, and PMs see a consistent findings doc no matter who ran the study.